**`goal` and `metrics` in `_state.json`**

`goal` and `metrics` are keys of `_state.json`, the state and report configuration file of a `/claude-api hillclimb` loop on a Claude-powered app. `metrics` can list scores of different kinds. `goal` names the target being optimized, its direction and what must be held.

```json
{ "goal": {"target": "pass", "direction": "higher", "hold": ["cost_usd"]},
  "metrics": [
    {"id": "pass",      "kind": "binary", "label": "Pass"},
    {"id": "quality",   "kind": "judge"},
    {"id": "verbosity", "kind": "float",  "better": "lower"}
  ] }
```

In this setup the loop tries to raise `pass` while holding `cost_usd`.